**Seeing cost and usage for one AWS region on Claude Platform on AWS**

To learn how much cost or usage came through `us-west-2` on Claude Platform on AWS, look at the workspaces bound to that region in the Claude Console. This works because no workspace spans two regions, and because cost and usage are tallied by workspace. Quotas, files, batches, and Skills are grouped the same way. The per-region view is a result of this per-workspace roll-up.